Counting badges gives the wrong answer to the question of who finished a Claude Academy course: a course may offer no badge at all, and an issued badge may later be revoked or deleted. A Claude Enterprise organization reading enrollments through the Admin API tests whether `status.type` is `completed`, a status that also includes `completed_at`. With Anthropic's Python SDK:

```python
client = anthropic.Anthropic()

for enrollment in client.organization.academy.enrollments.list(
    order_by="updated_at", order="asc", limit=1000
):
    if enrollment.status.type == "completed":
        print(enrollment.course_id)
```